**What is Claude Academy, and do I have to pay for it?**

Claude Academy is Anthropic's learning site for Claude, and it is free. You can find it at academy.claude.com. The site publishes four kinds of material: courses, lessons, tutorials, and use cases. Its subjects include Claude itself, Claude Cowork, Claude Code, and the Claude Developer Platform, along with other topics. Someone who wants to learn Claude Code and someone who wants to build on the Claude Developer Platform can both find material there. Anthropic runs academy.claude.com at no charge to learners, and a Claude Academy connector in the claude.com marketplace lets Claude search and show that material from inside a conversation.